Two banners are planned for a resume-feedback site: "busy, try shortly" for rate limits and "paused for now" for the monthly spend cap on Messages API calls. The Claude Python, TypeScript, and C# SDKs give an error code its own exception class, which makes the split possible. A class also catches its subclasses, so the narrower one must be tested first:

```typescript
if (err instanceof Anthropic.EnforcedSpendLimitReachedError) {
  showPausedBanner();
} else if (err instanceof Anthropic.RateLimitError) {
  showBusyBanner();
}
```

With the order reversed, `RateLimitError` would also take `EnforcedSpendLimitReachedError`, and the first banner would appear for both causes. Python names the narrow class `anthropic.EnforcedSpendLimitReachedError` and places its `except` above `RateLimitError`. In C#, `AnthropicRateLimitException` also catches `Anthropic.Models.AnthropicEnforcedSpendLimitReachedException`, so the latter's `catch` goes first.